`runner_pool_restricted` is a `400` code from the Claude Tag API (beta, Claude Enterprise only). The request would put a channel or workspace on a restricted runner pool or take it off one. The message is one of these, where "place" means a channel or workspace:

```text
settings.environment_id: names a restricted runner pool, which an organization owner chooses in claude.ai
```

```text
settings.environment_id: this place runs on a restricted runner pool, which an organization owner changes in claude.ai
```

Ask an organization owner to make the change in claude.ai.